**Tutorial: flag Claude Enterprise members who are close to their limit**

This script uses the Python SDK and the Spend Limits API, available to Claude Enterprise organizations only, to print members who have used 80 percent or more of their effective spend limit. The client reads an Enterprise Admin API key with the `read:spend_limits` scope from `ANTHROPIC_API_KEY`.

```python
from decimal import Decimal

import anthropic

client = anthropic.Anthropic()

rows = client.beta.organization.spend_limits.effective.list(limit=20)

for effective_limit in rows:
    scope = effective_limit.scope
    if scope.type != "user":
        continue
    amount = effective_limit.amount or "unlimited"
    if amount == "unlimited":
        continue
    cap = Decimal(amount)
    spent = Decimal(effective_limit.period_to_date_spend)
    if cap > 0 and spent >= cap * Decimal("0.8"):
        print(f"{scope.user_id}: ${spent / 100} of ${cap / 100}")
```

The loop reads `scope.user_id` only for rows whose scope type is `user`. A null amount means unlimited, so those members are skipped.

`Decimal` is there because money arrives as strings in minor units of the billing currency. For USD those units are cents, so `"50000"` prints as 500 dollars after division by 100. Binary floating-point is a poor choice for large values.

Take the output as a hint and not a ledger. `period_to_date_spend` counts spend since the current period started and can include a fraction of a unit, as in `"41280.125"`. It might also be `"0"` while the reading is temporarily unavailable, and in that case the script would miss a heavy spender.

The SDK requests further pages during iteration, so `limit=20` sets the page size and not the total. Those requests count toward 60 per minute for the organization, one limit shared by all eight endpoints, and excess requests return 429 Too Many Requests.